**Q: My agent on Claude Managed Agents has to deliver a monthly PDF plus an Excel workbook. Do I need to author skills for that? Also, do built-in ones count toward any limit?**

No authoring is needed for those formats. Four prebuilt skills cover common artifacts: `xlsx` for spreadsheets, `docx` for documents, `pptx` for slide decks and `pdf` for PDFs. Add `pdf` and `xlsx` to the agent config for your job. If you later want a skill of your own, a custom skill is attached by its `skill_id`.

Prebuilt skills do count toward the limit. A session can have up to 500 skills, with prebuilt and custom ones added together. Your two prebuilt skills would leave room for 498 more.